**Our caching numbers shifted after a release that added several Claude Platform features at once. Which ones are known to touch the cache?**

Two to examine are Context Editing and Tool Search. Context Editing, the feature that clears content from the context according to its configuration, has an effect on the prompt cache. Tool Search, one of the tools on Claude Platform, interacts with the cache as well. If your release enabled either one, it is a reasonable suspect, and if it enabled both, look at them separately so that you can tell their effects apart. The Claude Platform documentation covers the cache behavior with each feature: the prompt cache effect under Context Editing and the cache interaction under Tool Search.